`expires_at` records when the access token of an MCP (Model Context Protocol) OAuth vault credential expires. In the Claude API's beta Update a Credential endpoint, it sits inside `auth` when `type` is `"mcp_oauth"`. The value is an RFC 3339 date-time and must be in the future. Leaving the field out keeps the stored expiry. A request with a new `access_token` should include its `expires_at`, because otherwise the new token keeps the old expiry.

```json
{
  "auth": {
    "type": "mcp_oauth",
    "access_token": "NEW_ACCESS_TOKEN",
    "expires_at": "2030-01-15T10:00:00Z"
  }
}
```